**When `anthropic-workspace-id` is and isn't needed on Claude Platform on AWS**

`anthropic-workspace-id` accompanies inference and resource API calls on Claude Platform on AWS, carrying the ID of the workspace they target. The Admin API workspace endpoints are an exception and don't require the header. Among them, create and list act on the organization, while get, update, and archive read the workspace ID from the URL path.